A live artifact page in a third-party (3P) Claude Desktop deployment can send its first request to Claude with no question to the user, following a change in v19.56994.1 on 2026-12-22. Those requests add to the organization's usage, although the app continues to cap their number. An admin who doesn't want artifacts calling Claude at all sets `artifactsClaudeEnabled` to `false`.